A teacher should be able to give students the handout without editing it first. That only works if nothing in the questions or choices marks the right answer, points to an error pattern or mentions a next step, whether through bolding, a symbol, a label, an annotation or other formatting. Anthropic's `k12-check-for-understanding` skill makes this a drafting rule for Claude in `references/math.md`.